**What are my options, start to finish, for getting Claude Fable 5.2 to talk more during long tool-calling turns?**

Anthropic documents three. First, your harness (the code running the agent loop) can append a reminder as a turn-scoped system message after several tool-calling steps give the user nothing to read. That route needs mid-conversation system messages, and the `clear_at: "next_user_message"` setting it uses is in beta (`mid-conversation-system-clear-at-2026-08-21` header). Second, system prompt text can ask for an opening line, brief updates and a closing recap. It suits a human directly in the loop and combines with the reminder. Third, one system prompt sentence can request periodic updates:

```text
Every few tool calls, give the user a one-line update on where things stand.
```

That sentence substitutes for the reminder when the harness can't add one or the platform lacks mid-conversation system messages.